A regular memory sync, which a self-hosted Claude Managed Agents worker (beta) runs after a tool call once the sync interval has passed, moves data both ways. It writes memories that changed in the store onto the sandbox disk, and it uploads files the agent modified. SDK workers (`EnvironmentWorker`) add a narrower step when the session goes idle: they upload changed files right away, without downloading or deleting anything. If the agent makes no further tool calls, the final sync is the next time anything syncs.